**`applyHostFonts` and the `resourceDomains` allowlist**

`applyHostFonts(fontCss)`, from the TypeScript SDK `@modelcontextprotocol/ext-apps`, injects Claude's `@font-face` rules for Anthropic Sans into an MCP App. The font files are served from `https://assets.claude.ai`, and they load only if the UI resource's CSP allowlist, `_meta.ui.csp`, includes that origin in `resourceDomains`:

```ts
_meta: {
  ui: {
    csp: { resourceDomains: ["https://assets.claude.ai"] },
  },
},
```

Listing an origin in `resourceDomains` also adds it to `script-src` and `style-src`, so the array should hold only origins you trust to serve executable code.